**Q: I found a handy sample that imports from `@modelcontextprotocol/sdk/...`, but my server is on `@modelcontextprotocol/server`. I should leave that sample out, shouldn't I?**

Correct. Imports from `@modelcontextprotocol/sdk/...` mark a sample as v1 of the MCP (Model Context Protocol) TypeScript SDK, while `@modelcontextprotocol/server` is v2. The mcp-builder skill in Anthropic's anthropics/skills repository warns against mixing the two major versions in one project, because v1 code samples don't apply to v2.

The skill says to pick one version before writing code. It describes v2 as the current stable release, intended for new servers, and v1 as receiving bug and security fixes only. For patterns and examples that fit your project, the skill points to its TypeScript Guide (v2).